A Go service behind a warehouse-picking assistant fetches each client's record from Claude Platform. The engineer expected to see whether Anthropic had limited the client, yet the response holds no such information, and the code sets no headers by hand.

These records are user profiles, and the missing fields are `enforcement_status` and `enforcement_actions`. A user profiles beta in the `anthropic-beta` header leaves both out, and some releases of the SDK and CLI beta namespace add that beta on their own. Calling the non-beta namespace avoids it:

| Language | Instead of | Call |
| --- | --- | --- |
| C#, Go | `client.Beta.UserProfiles` | `client.UserProfiles` |
| Python | `client.beta.user_profiles` | `client.user_profiles` |
| TypeScript | `client.beta.userProfiles` | `client.userProfiles` |
| Java | `client.beta().userProfiles()` | `client.userProfiles()` |
| PHP | `$client->beta->userProfiles` | `$client->userProfiles` |
| Rust | `client.beta().user_profiles()` | `client.user_profiles()` |
| CLI | `ant beta:user-profiles` | `ant user-profiles` |

For this Go service, the change is from `client.Beta.UserProfiles` to `client.UserProfiles`.